Lucía's company stamps its own recipient value on every identity token that it issues. She left the recipient check out of her Claude API access rule, thinking that anything would then pass, and her tokens still do not qualify.

Omitting `match.audience` from a Claude API federation rule does not switch the check off. The JWT's `aud` claim must then equal Anthropic's expected audience for the issuer. Setting `audience`, up to 1024 characters, overrides that default with an exact match against `aud`. If `aud` is an array, a match on any element is enough.

```json
{
  "match": {
    "audience": "internal-batch-jobs",
    "subject_prefix": "batch-runner"
  }
}
```

Lucía keeps `subject_prefix` alongside it, since `audience` alone is not sufficient: the rule also needs `subject_prefix` (not wildcard-only), `claims` or `condition`.